A flagged message from an airline's crew-scheduling assistant shows a caller ARN with a role session named after a colleague. The developer investigating it is about to write that name into the report.

Caution is warranted. On Claude Platform on AWS, a message read from the Safety Cases API (beta, part of the Compliance API) gives the sender as a `federated_actor`, which names the AWS caller through two fields. `provider.signed_principal` is the IAM principal's ARN, and AWS signs it. `subject` is the caller's identifier, and when it is a role session's ARN, the caller might have chosen the session name.

The developer records `provider.signed_principal` as the AWS-signed value and treats the session name as a hint. To learn which person wrote the prompt behind the Safety Case, the team checks its own logs of message IDs.